The Claude Skills Cookbook is provided under the MIT License. It lives in the `skills/` directory of Anthropic's `anthropics/claude-cookbooks` repository on GitHub and serves as a guide to Claude's Skills feature, in which Skills are organized packages of instructions, executable code and resources that give Claude specialized capabilities for specific tasks. Its README, `skills/README.md`, states the license near the end and refers readers to the LICENSE file for details.